From v2.1.283, you move through and pick messages in Claude Code's rewind menu using the Select actions that serve generic lists, with their default keys plus whatever you bound in the `Select` context. `Home` and `End` take you to the two ends of the list. When you want a key changed only in this message list, bind the Select action in a separate context that ships with no actions and no defaults: `MessageSelector`.